**Q: How long am I supposed to wait after the Claude API rate-limits me? Right now I just guess.**

The 429 response usually tells you. Three sets of headers are worth reading:

- `retry-after` is the number of seconds to wait before retrying.
- `anthropic-ratelimit-*-limit` shows your limits.
- `anthropic-ratelimit-*-remaining` shows how much quota is left.

Use the `retry-after` value in place of your guess, and use the other two to see how close you are to each limit. Your code should also handle the case where `retry-after` is missing. A 429 for the usage tier's monthly spend cap omits it, and retries of that error fail until access resumes.